Claude for Manufacturing's `custom-connector` skill assigns tiers of its access ladder to two hard-to-reach kinds of system. An on-prem system behind a firewall with no external reachability goes to Tier 7, the scheduled export, and Claude is told not to design around a VPN the customer hasn't agreed to. Genuinely undocumented homegrown software goes to Tier 4, a read-only database view, or to Tier 7. For such software the skill expects the customer's own developer to be the only reliable source of truth.